**Required and optional headers when archiving an MCP tunnel**

When assembling a Claude API request that archives an MCP tunnel, the value `mcp-tunnels-2026-06-22` has to appear in the `anthropic-beta` header, while `anthropic-workspace-id` and `anthropic-version` are optional strings that may be sent or left out. These headers apply to Archive Tunnel, called as `POST /v1/tunnels/{tunnel_id}/archive`. It belongs to the research-preview Tunnels API, which can change with no deprecation period.